**Just getting started with Inference hooks. Do I have to switch something on before my server hears about prompts, and how often will it be called?**

The setting you need, **Check prompts and tool calls**, is already on by default. With it on, the `prompt` event fires once for each governed inference request, before inference starts, and your AI security server (the HTTPS service that returns allow or deny) gets to judge the request first. If someone in your Claude Enterprise organization has turned that setting off, `prompt` doesn't fire.

`prompt` is one of three hook events in Inference hooks. The other two are `tool_call`, for tool calls in Claude's response, and `file`, for file checks, which are in beta. Each of those also depends on a setting of its own.